"But I'm already logged in," says Adaeze, an event planner. She asked Claude to check a booking on a venue site in the Claude desktop app, and the side panel showed a sign-in page, even though the same site is open and signed in on her everyday browser.

This is expected. The side panel is Claude's built-in browser, and it is separate from users' own browsers. In it, Claude doesn't see logins from those browsers unless the user chooses to import them. Adaeze has two ways forward there: sign in to the venue site directly in the built-in browser, or import cookies and site data from her other browser so the site opens already signed in. On Team and Enterprise plans, importing depends on her organization leaving **Import cookies from other browsers** turned on.